**Q: We're rolling out Claude in Excel and Word, and our data team wants adoption numbers in our own BI tool. Is there a programmatic way to get them?**

Yes. The Claude Enterprise Analytics API is built for this. Enterprise administrators use it to pull usage of Claude for M365, meaning Claude for Excel, PowerPoint, Word, and Outlook, into their own business intelligence or reporting pipeline.

Check your deployment mode first. The API applies only when your users sign in directly with their Claude accounts. If the add-ins connect through a third-party platform such as Amazon Bedrock, Google Cloud Vertex AI, Microsoft Foundry, or an LLM gateway, usage is tracked through your cloud provider's billing console and your gateway's logging. The Claude Enterprise Analytics API reference guide on support.claude.com covers the endpoints, request shapes, and aggregation windows.